# Comparison: two routes behind the Request more button in Claude Desktop

Claude Desktop can show a **Request more** button to a user who needs a higher limit. The button either files a request with a Claude apps gateway's admins or opens a page that your organization runs.

| | Request inside the app | Your own page |
|---|---|---|
| Minimum version | 20.10192.0 | 20.24353.0 |
| Setting | Gateway configuration sets `admin_groups` and doesn't set `blocked_message` | `usageLimitRequestUrl` holds the page's address |
| When it appears | The user is at or near their own weekly or monthly spend limit | The user has reached a Claude apps gateway's spend limit or the token limit and can't ask for more in the app |
| Other conditions | The gateway's version supports requests, and the user isn't in `admin_groups` | Devices are updated before the key is set |
| Result of a click | An open request for members of `admin_groups` | Your page opens |

The in-app route keeps the exchange within Claude Desktop. Admins get no email from the gateway. They see the open request count beside **Apps gateway admin** in the account menu, and on that page they raise the user's limit or the group's budget, or they dismiss the request.

The external page applies only where the in-app route is unavailable to the user. One such case is a Claude apps gateway whose configuration sets `blocked_message`, which rules out in-app requests. Roll out 20.24353.0 or later before setting `usageLimitRequestUrl`, because an earlier Claude Desktop version doesn't recognize that key.